Call order matters when displaying pieces of Zoom's prebuilt video interface, such as the participants list or the settings panel. The session has to be started first, and component calls come afterward. The Zoom plugin's `ui-toolkit/web` skill lists this among its must-remember rules for the Zoom Video SDK UI Toolkit, which say never to call components before `joinSession`.